BM25 names the natural-language variant of the tool search tool on Claude Platform, and its type is `tool_search_tool_bm25_20251119`. With it, Claude looks for tools in the request's catalog by writing queries in ordinary words, up to 500 characters long. Model support matches that of the regex variant: both are available on Claude 4.5 and later models.

```json
{"type": "tool_search_tool_bm25_20251119", "name": "tool_search_tool_bm25"}
```